A contractor who builds Slack admin tooling relies on a safety net: if someone picks an active channel by mistake, deletion fails because Claude is still on. At one customer, the active `#pricing` channel was removed on the first try.

That customer's organization has a restricted compliance configuration, such as zero data retention. In the Claude Tag API (beta, Claude Enterprise organizations only), such an organization can't turn Claude off through the API, so its removal request removes the channel even while Claude is on. The tool needs its own confirmation step for that customer.

Two refusals still apply to every organization, whether Claude is on or off. A group direct message can't be removed, and neither can a channel with certain settings that an organization owner manages in claude.ai, such as a restricted runner pool. Each returns `400` with no `error_code`.